**Shape and placement of the `wait` answer**

The answer to a `wait` call in async tools is a plain `tool_result` block in the next `user` message on the Claude Messages API. It can't have `status: "running"`. Late results, the later `tool_result` blocks for earlier async calls, go in the same message:

```json
[
  { "type": "tool_result", "tool_use_id": "toolu_02", "content": "A result arrived." },
  { "type": "tool_result", "tool_use_id": "toolu_01", "content": "Build finished with 2 warnings." }
]
```

Here `toolu_02` is the `wait` call and `toolu_01` is the earlier build call.